# Timeline of an @claude Request in Claude Code Action

This sequence follows one request through Claude Code Action (`anthropics/claude-code-action`), the GitHub action that runs Claude on pull requests (PRs) and issues, starting from a mention in a comment.

**Stage 1: the mention.** A user writes a comment containing `@claude`. Matching relies on word boundaries, which means `@claude` must be a complete word. A comment that says `@claude!`, `@claude-bot` or `claude@mention` does not trigger Claude unless the `trigger_phrase` has been customized.

**Stage 2: the branch.** The place where the comment was posted decides where commits go.

- On an issue, Claude always creates a new branch with a timestamp.
- On an open PR, Claude pushes directly to the existing PR branch.
- On a closed or merged PR, Claude creates a new branch, since it cannot push to closed PR branches.

**Stage 3: progress and results.** The action configures Claude to respond in one comment and keep updating it, so that the discussion is not cluttered. Checkboxes in that comment show task progress, and the final results appear there too.

**Stage 4: inspection.** To debug what Claude was doing, the user checks the GitHub Action log for Claude's run, where the full execution trace is recorded.